**Q: I'm new to all this, so apologies if it's basic. My team wants to integrate with Zoom Contact Center, and I'm unsure where the integration would even run. What are the options?**

There are three surfaces, meaning places where the integration runs, according to the Contact Center Integration guide in the partner-built Zoom plugin for Claude. The developer chooses among a Contact Center app in the Zoom client, a website embed, and a native mobile app.

Each choice comes with a different approach. The Zoom client app uses engagement APIs and events, with state kept by `engagementId`. The website embed uses campaign/web SDK scripts with readiness gating. The native mobile option uses Android/iOS SDK service lifecycle patterns.